# Briefing: who safeguards a Claude Tag gateway connection

**Position.** The README of the Claude Tag gateway sample (anthropics/claude-tag-wif-gateway-sample) states that Anthropic does not review a customer's gateway configuration. It names two safeguards: the console's connection check and the customer's own verification.

**What the admin asserts.** The **Connect a gateway** dialog includes the checkbox "This gateway checks that each token's subject belongs to your organization". It should be ticked only when every subject from outside the organization is rejected. In the sample, the `principals` and `organization_principals` mappings provide that. The optional `channel_principals` mapping would accept a matching channel ID from any organization, so it stays commented out, which is how the example config ships.

**What the console tests.** The connection check sends two empty-bodied POST requests to the gateway address. A token for a control agent in the customer's organization has to get 2xx, and a token whose subject names a different organization has to get 401 or 403. The sample's code refers to this as the registration test.

**What the customer verifies.** In a new thread, in a channel under the gateway's scope, the customer asks @Claude to call `GET /list-services` on the gateway address and report the result. The authorization log should then show an accepted token whose subject mapped to the expected principal. Wrong audiences, issuers, signatures and expired tokens are left to the sample's test suite.

**Where the evidence is.** Each decision produces one JSON line on standard error from the Python logger `gateway.access`: INFO with verified subject and principal for acceptances, WARNING with a reason for rejections, and never the token. Where logging is already configured, the gateway adds no handler and uses the existing ones, with that logger set to INFO.